**Q: Before I start clicking around, what does the submission flow for a plugin in Anthropic's directory look like from beginning to end?**

Open the developer portal at claude.ai/directory/manage, select **Submit new**, and pick **Plugin bundle** when asked what you'd like to submit. Five steps follow, in this order:

1. **Source**: enter the GitHub repository and validate the plugin.
2. **Listing details**: check how the plugin appears in the directory.
3. **Data handling**: answer the questions about the data the plugin handles.
4. **Compliance**: check the contact email and select the acknowledgements.
5. **Review and submit**: confirm the details and choose how new versions reach the directory.

You finish by selecting **Submit for review**. Anthropic checks the version before it can go live.